**Nightly cron job pinned to `claude-opus-4-20250514` errors on every run. Outage or something permanent?**

Permanent. Anthropic retired Claude Opus 4, the model behind the ID `claude-opus-4-20250514`, on June 15, 2026. From that date every request to it on the Claude API returned an error, so retrying the job or waiting until tomorrow night won't help. The replacement Anthropic recommended for Claude Opus 4 was Claude Opus 4.8, so point the job at that model. If other jobs pin `claude-sonnet-4-20250514`, check them as well: Claude Sonnet 4 was retired the same day, with Claude Sonnet 4.6 as its recommended upgrade.